# True or False: Keeping Claude Opus 4.5 and Claude Opus 4.6 Minimal

Overengineering means building more than a task needs. Judge each statement, then read the answer.

**1. "Overengineering only shows up as longer functions."** False. In Claude Opus 4.5 and Claude Opus 4.6 the tendency appears as extra files, abstractions that aren't needed, and flexibility that wasn't requested. If you see it, add specific guidance. Anthropic's sample prompt begins, "Avoid over-engineering. Only make changes that are directly requested or clearly necessary," and then covers scope, documentation, defensive coding, and abstractions.

**2. "Under that prompt, Claude may tidy the code next to a bug it is fixing."** False. Features, refactors, and "improvements" beyond the request are excluded, and the prompt says that a bug fix doesn't need its surrounding code cleaned up.

**3. "A simple feature should ship without extra configuration options."** True. The prompt states that a simple feature doesn't need extra configurability, and it rejects designing for hypothetical future requirements.

**4. "An operation performed once deserves its own utility function."** False. Helpers, utilities, and abstractions for one-time operations are ruled out.

**5. "The prompt tells Claude to drop validation entirely."** False. Validation stays at system boundaries, the places where outside data enters, with user input and external APIs as the named examples. Inside those boundaries Claude is told to trust internal code and framework guarantees.

**6. "A fallback for an impossible situation is harmless, so the prompt allows it."** False. Error handling, fallbacks, and validation for scenarios that can't happen are all to be left out.